At a public aquarium, the maintenance assistant's lead agent can adjust tank pumps through an MCP server. The developer wants no improvised helper to inherit that ability.

Claude Managed Agents (beta) limits a predefined agent, one you created and listed, by what its definition declares: give it only the servers it needs. An inline agent is unsaved and uses the lead's servers and tools, so it can't be narrowed like that. Inline agents are on by default, so turn them off under both `subagents` and `workflows`:

```json
{
  "multiagent": {
    "type": "multiagent_20261001",
    "subagents": {
      "type": "enabled",
      "inline_agents": { "type": "disabled" },
      "predefined_agents": ["agent_01J8XkN5uT3vHpLqRfWdY2"]
    },
    "workflows": {
      "type": "enabled",
      "inline_agents": { "type": "disabled" },
      "predefined_agents": ["agent_01Lm4cV8yQ2tNs7XbKdR5h"]
    }
  }
}
```

Each `predefined_agents` list needs at least one agent; with inline agents off, an empty list fails with a 400 error. The `multiagent_20261001` type isn't available on Amazon Bedrock.